A streaming proxy or wrapper that serves as a Claude app's entry point (the code that takes user input and produces the output) may not surface `model`, `usage` or `stop_reason`. An eval report cannot derive cost or flag truncation without those fields. The recommended fix is a small additive change to the proxy's final event so that it carries them, which lets the eval runner record them for each case.